Reconnect with a new token, then list past events: a client of self-hosted Claude Managed Agents needs this routine once the server runs a release later than 0.17.0. It covers the case where events stop arriving with no error even though the turn hasn't ended. The trigger is an expired single sign-on token, since those releases started shutting the event stream 1 minute past expiry. Listing recovers whatever the client missed while it was disconnected.